**Q: Doesn't the event stream pick up where it left off? I figured reopening it would resend whatever a Claude Managed Agents session emitted while my laptop was asleep.**

It doesn't. A Claude Managed Agents session delivers events over SSE (server-sent events), and SSE has no replay. When the connection drops mid-session and you simply open the stream again, the new stream starts from "now". Everything the session emitted during the gap is missing from it, and nothing tells you so, because the loss is silent.

To recover those events, fetch the full event history with `events.list()` on reconnect (in the TypeScript SDK, `client.beta.sessions.events.list(session.id)`) before you consume the live stream. Then dedupe on event ID as the live stream catches up.